How does an application retrieve a file that the code execution tool or a skill (a reusable package of instructions, metadata and optional scripts) has created? And how does it reuse an input file across requests by citing a `file_id` after uploading it just once? On Claude Platform one API covers both the download and the upload-once case, and it is the Files API.